`python3` has to be on the runner's `PATH` for one kind of workload in a Claude Code self-hosted environment (public beta, Team and Enterprise plans), where runner processes execute sessions on the organization's infrastructure. For these sessions the control plane supplies hooks, and those hooks invoke `python3`. The same workload raises the minimum Claude Code version on the runner to v2.1.229. Both requirements apply when the runner serves Claude Tag sessions.